Testers of a hiking-trail journal kept missing one way into the app. The developer had tucked the Claude entry link into the footer of the login screen, far below the password form and the other account providers. The placement rule for the Claude sign-in button in Claude Platform OAuth is short: the button goes next to the application's other sign-in options. In this journal, that means moving it out of the footer and into the group where the other ways of signing in already sit. The button itself is an `<a>` element with the `claude-button` class, and that element goes in the page's markup at the spot where the button appears. Claude Platform OAuth is prerelease software in beta; endpoints, parameters and behavior can change during the beta, and it might not be suitable for production use.